**Retry button or immediate error?**

*First time building OAuth. While someone signs up through our Claude connector, our call to identify them might break. Not a denial, just a failure. Do I bail out straight away?*

Give them another attempt first. In sign-up from a connector, which is in beta, your authorization server holds Claude's authorization request while it sends its own sign-in request to `auth.claude.com`. If that sign-in request fails for any reason other than `access_denied`, keep Claude's request saved and offer to try again.

If the retry fails too, redirect the browser to the `redirect_uri` from Claude's request with Claude's `state` and `error=server_error`. An `access_denied` result is handled differently: you show your login page with a way to cancel.